**`400` and `404` on channel, workspace, credential and domain entry IDs**

`400` is the Claude Tag API's answer to an `id` that isn't a valid identifier of its kind. `404` applies once the identifier is valid but can't be matched. For a channel or workspace ID, that means it names none of the organization's channels or workspaces. For a credential or domain entry ID, it means the Bundle given in the path doesn't hold that item. This behavior is part of the beta Claude Tag API, available to Claude Enterprise organizations only.